Hana maintains an MCP (Model Context Protocol) client for data analysts. One analyst created an OAuth client in the server's configuration interface and now holds a client ID, but the app has no place to enter it.

Pre-registration fits this case, where client and server already have a relationship. The MCP specification, version `2026-07-28`, says clients SHOULD support an option for static client credentials, such as those a pre-registration flow supplies. It describes two possible forms:

1. Hardcoding a client ID, plus client credentials if applicable, specifically for the MCP client to use with that authorization server.
2. Presenting a UI where users enter these details after registering an OAuth client themselves, for example through a configuration interface hosted by the server.

Because the analyst did the registration personally, the second form matches. Hana adds a form that accepts the client ID and any accompanying credentials.